**Showing users progress while an agent works**

While an agent built on the Claude API moves through a series of tool calls, the people using the application can be given something to read. Claude writes short progress notes between those calls, and a beta from Anthropic's September 1, 2026 changelog makes them available to the developer. The beta is known as progress notes from thinking, and the notes are obtained by giving `thinking.display` the value `updates`:

```
thinking.display: updates
```